**Can the Enterprise Frontier Safeguards bucket live in an AWS account that several teams share? And can we audit deletions?**

Weigh the exposure before sharing. Anyone in that account who can create IAM roles, or who holds wide S3 and KMS rights, is able to read transcripts, review files and file metadata in the Enterprise Frontier Safeguards (EFS) bucket. The same people can delete files and cut off Anthropic's access.

For auditing, turn on CloudTrail data events for the bucket. Each delete made by a role is then recorded, with an event that names the role and its source identity. Objects removed through S3 lifecycle expiry do not show up in those events.